Personal Finance in Claude, announced in beta on November 5, 2026, lets users connect their bank and card accounts and then ask about their money in their own words. According to Anthropic, Claude draws its answers from the user's balances and transactions and gives them in everyday language. It can also explain any term that is new to the user.